**Paused turn has two finished tool calls and a third cut off halfway. Run the two now and send results?**

Not yet. Under Resumable Messages, the beta Claude API feature (header `resumption-2026-10-08`) that lets a turn pause and resume with a token, a pause can land inside a call to a client tool, meaning a tool that your code runs. Never parse or run the third, incomplete call.

The two finished calls wait as well. While the turn is pausing, send each complete `tool_use` block back alongside the turn's other complete blocks, with no `tool_result`. Execution comes later: when `stop_reason` is `tool_use`, you run the calls from every response of the turn, apart from skipped calls.